# Configuration review: a plan to restrain one connector in Claude for Microsoft 365

An admin whose members sign in to the Claude for Microsoft 365 add-in through the Enterprise Admin Console submitted this plan for a FactSet MCP server listed under "Managed MCP servers":

1. Set the server's "Default state" to "Off", so that members start without it in Excel.
2. Hide the "Always allow FactSet tools" button on the approval card, so that every call needs a fresh approval.
3. If step 2 has no switch, add a rule under "Tool policy" to get the same effect.

**Step 1 has no effect in the add-in.** "Default state" is a setting that the add-in doesn't read. A server marked "Off" behaves like every other server there. Switching it off is left to each member, in the add-in's "Connectors" menu.

**Step 2 can't be done.** The approval card is what the add-in shows before a tool call, and its "Always allow" button lets a member approve all of that server's tools at once. Nothing in the console removes the button.

**Step 3 does something different from what was intended.** A rule doesn't edit the card. Once a server has any tool policy rule, whatever its value, the add-in stops connecting to that server. A rule in the server's own "Tool policy" takes it away from all members in the add-in, and neither the add-in nor the console explains why it's missing.

**Recommendation.** Decide who may use FactSet's tools at all. Members who keep the server will have the "Always allow" choice, and for members who shouldn't reach the tools, the supported control is to withhold the server.